**Do short toolset entries still work with the SDK union types?**

A request that disables a built-in tool with nothing more than its name is valid in Claude Managed Agents (beta):

```json
{
  "type": "agent_toolset_20260401",
  "configs": [
    { "name": "grep", "enabled": false }
  ]
}
```

The SDKs model each entry as a union with one member per tool, but that typing leaves the serialized JSON as it is. Entries limited to `name`, `enabled` and `permission_policy` pass with the discriminator present or absent, because the server works it out from `name`. Every response fills it in. That discriminator is the entry's `type` field, written `Type` in C# and Go.